# How to address schedule, link and share operations in the Zoom Scheduler API

These steps follow the Scheduler reference (`references/scheduler.md`) in the rest-api skill of the Zoom plugin, a partner-built Claude plugin in anthropics/knowledge-work-plugins.

**1. Start from the base URL.** The reference gives `https://api.zoom.us/v2` as the base URL, and each path below is added to it.

**2. Choose the schedule operation.** The schedules tag, a group of five operations, uses two paths. Each operation has an operation ID, which is its name in the inventory. Listing is `list_schedules` and inserting is `insert_schedule`. On one schedule, identified by `{scheduleId}`, the IDs are `get_schedule`, `patch_schedule` and `delete_schedules`.

```
GET    https://api.zoom.us/v2/scheduler/schedules
POST   https://api.zoom.us/v2/scheduler/schedules
GET    https://api.zoom.us/v2/scheduler/schedules/{scheduleId}
PATCH  https://api.zoom.us/v2/scheduler/schedules/{scheduleId}
DELETE https://api.zoom.us/v2/scheduler/schedules/{scheduleId}
```

**3. Look under other tags for links and shares.** The single use link operation, `single_use_link`, has a path that begins with `/scheduler/schedules`, but it is filed under the scheduling links tag. Creating shares is `create_shares`, under the shares tag. Both use POST.

```
POST https://api.zoom.us/v2/scheduler/schedules/single_use_link
POST https://api.zoom.us/v2/scheduler/shares
```

**4. Check the scopes for each operation.** The reference notes that scope names are defined per operation and frequently use granular scope names. It says to check the Zoom API Hub operation page for the exact scopes before implementation. An integration that inserts a schedule and also requests a single use link therefore has two operations to check.

**5. Know where the canonical definition is.** The reference places the canonical OpenAPI JSON for Scheduler at https://developers.zoom.us/api-hub/scheduler/methods/endpoints.json.